**Where can I learn about hooks, MCP and the other add-on stuff for Claude Code?**

*Okay, so everyone on my team keeps tossing around words like subagents and Skills and hooks, and I just nod along. I was going to take Claude Code 101 on Claude Academy anyway. Does it get into any of that, or is it only the basics?*

It does get into those topics. The fourth part of Claude Code 101, "Customizing Claude Code", has five lessons, listed in this order: "The CLAUDE.md file", "Subagents", "Skills", "MCP" and "Hooks". All three terms that your team mentions therefore have a lesson apiece, as do MCP and CLAUDE.md. "Hooks" is the final lesson of the course, and the course quiz comes directly after it.